**An admin panel for an agent's tool connections**

An administrator, Noor, oversees an internal agent that reaches a ticket system through an MCP (Model Context Protocol) server. When that link drops, the team restarts the whole agent. She asks for a panel that manages connections directly.

In the TypeScript Agent SDK, the `Query` object from `query()` manages MCP servers with these methods:

- `mcpServerStatus()`, resolving to `McpServerStatus[]`
- `reconnectMcpServer(serverName)`
- `toggleMcpServer(serverName, enabled)`
- `setMcpServers(servers: Record<string, McpServerConfig>)`
- `readMcpResource(serverName, uri)`
- `setMcpPermissionModeOverride(serverName, mode)`, where `mode` is `'default'`, `'auto'` or `null`

The last one resolves to `{ warning?: string }`, which the panel can display.

```typescript
// q is the Query object
console.log(await q.mcpServerStatus());
await q.reconnectMcpServer("tickets");
const { warning } = await q.setMcpPermissionModeOverride("tickets", "default");
if (warning) console.log(warning);
```